**`FORCE_AUTOUPDATE_PLUGINS` and the timing of update keys**

`FORCE_AUTOUPDATE_PLUGINS` is a setting that a user can put in their own Claude Code settings. In Claude Desktop on third-party (3P), it turns automatic plugin updates in Code sessions back on after an administrator stopped them with `disableAutoUpdates`, `disableNonessentialTelemetry` or `userPluginMarketplacesEnabled`. Those three keys have a second limit, which is timing. A key applies to the Code sessions that start after it reaches the device, and a session that was started earlier can still update plugins.